More than five hundred high-severity vulnerabilities, a count Anthropic writes as "500+," had survived decades of scrutiny and automated analysis before an AI model uncovered them, Anthropic reports on its cybersecurity solutions page. Neither long-running review nor automated tools had caught these flaws. The model Anthropic names for the discoveries is Claude Opus, listed beside the figure with no version number.